Mariana maintains a payments service and wants Claude Code to try a risky refactor of the billing module while her own half-finished edits sit in the same repository. Her workaround so far has been to copy the whole project folder to her desktop and point Claude at the copy.

Claude Code has a mode built for this, called worktree isolation. It runs Claude in a separate git worktree, a second working directory for the repository, placed under `.claude/worktrees/`. Claude's changes land there on a separate branch, apart from the directory where Mariana is working.

She turns it on by adding the `-w` flag when she starts Claude Code:

```bash
claude -w
```

When she wants to see what the refactor produced, `.claude/worktrees/` is the place to look.